Yuki noticed two oddities with her alert scripts for Claude Code in the terminal. They stay quiet while she is busy at the keyboard, and once an alert announced a permission request when the screen showed a different dialog entirely.

Both are normal for the `Notification` hook. Four of its types, `permission_prompt`, `idle_prompt`, `elicitation_dialog`, and `elicitation_url_dialog`, share their timing with desktop notifications. In terminal sessions they therefore fire only when she appears to be away: about six seconds without typing for the permission and elicitation types, and about 60 seconds after a finished response for `idle_prompt`.

The early alert has a related cause. If a permission request or an MCP elicitation (a server's form or browser URL request) arrives while another dialog is on screen, its six seconds are counted from the moment it arrives. The notification can then reach her while the request is still queued behind the open dialog.